**Q: Saved the half-finished text from a broken Claude stream. Which role does it go under in the next request?**

That depends on the model generation.

On Claude 4.5 models and earlier, make a new Messages API request that puts the saved text at the beginning of a new assistant message. Stream that request, and the remainder of the response arrives from where it broke off.

On Claude 4.6 and later, the saved text belongs in a user message, together with an instruction to carry on. A sample wording, where the bracketed placeholder stands for your saved text:

```text
Your previous response was interrupted and ended with [previous_response]. Continue from where you left off.
```

Either way, resume from the most recent text block, since tool use and thinking blocks cannot be partially recovered. If the stream used structured outputs or strict tools, skip continuation and resend the original request.